All 12 plugins are affected when a user of Anthropic's claude-for-legal repository changes their company name, industry, jurisdictions, practice setting or stage, because those values are shared across the plugins. They are stored in `~/.claude/plugins/config/claude-for-legal/company-profile.md`. Writing such an edit to that file, and warning the user that any plugin reading their jurisdiction footprint will now see the new value, is what the commercial-legal plugin's `/commercial-legal:customize` skill directs Claude to do.